A tools administrator supports the engineering environment at a semiconductor firm. Her managers have asked two things: how an AI coding tool would fit into the setup the engineers already use, and whether its abilities for chip work justify planning around it.

Both questions are listed topics of Anthropic's on-demand webinar "Claude Code for Semiconductor Teams." On the first, the webinar covers how to integrate Claude Code into an existing engineering environment using MCP (Model Context Protocol) servers. On the second, it covers where Claude's capabilities stand for semiconductor use cases and what is on the roadmap. The format is an open ask-me-anything with Anthropic's Eric Burns, Mahima Rupakula and Jeff Garcia. To prepare her answer, she can watch the session at https://claude.com/resources/webinars/claude-code-for-semiconductor-teams.